An auction house's lot-description drafter runs on an Azure VM in an older Microsoft tenant. Its developer borrowed an access rule from a friend's project, swapped in the right IDs, and still cannot reach the Claude API.

The borrowed rule may match a claim name that this tenant's tokens lack. In Workload Identity Federation (WIF), an Anthropic federation rule lists claims that the Microsoft Entra token must carry, and a rule that matches on a missing claim never passes, whatever value it holds.

Decode the Entra token and read `ver`, which shows the token version. With `"ver": "2.0"`, the managed identity's client ID is in `azp`. With `"ver": "1.0"`, the client ID is in `appid`, not `azp`, so a rule written against `azp` fails with the opaque `401` `authentication_error` response. Use only claim names present in the decoded token.